Stacked bars seemed the obvious design for a hotel group's adoption dashboard: one segment per Claude product, adding up to everyone active that week. Some bars now rise above the overall weekly figure.

Activity summaries in the Claude Enterprise Analytics API count users of Chat and Cowork unified (Cowork's features inside claude.ai chat) in three fields:

- `chat_cowork_unified_daily_active_user_count`
- `chat_cowork_unified_weekly_active_user_count`
- `chat_cowork_unified_monthly_active_user_count`

These counts can overlap with the chat or Cowork counts. One person can be in both on a day when some of their activity is still reported under chat or Cowork. A weekly or monthly window can include them in both whenever it holds activity of both kinds, even on different days, such as days before and after they started using the unified experience. Side-by-side bars avoid implying a sum, and the headline should come from the overall active user count.